Teams locked in an escape room ask a tablet for hints, and a PHP backend gets those hints from Claude. To work out which requests belonged to which team, the developer has been matching log timestamps against the booking calendar.

With OpenTelemetry tracing in the Anthropic PHP SDK, a single request can carry a conversation ID, a label for the conversation that the request belongs to. It goes in the call's request options, next to the usual `maxTokens`, `messages` and `model` arguments:

```php
$message = $client->messages->create(
    maxTokens: 1024,
    messages: [['role' => 'user', 'content' => 'We are stuck on the clock puzzle']],
    model: 'claude-opus-5-6',
    requestOptions: ['openTelemetry' => ['conversationId' => 'conv_42']],
);
```

The nesting runs `requestOptions`, then `openTelemetry`, then `conversationId`. Because the option is set on one call, the backend passes the team's own ID, such as `conv_42`, each time that team asks for a hint.